**How do I tell whether one of our admins applied HIPAA mode to local Claude Code and Cowork, or whether Anthropic did it?**

Read the `reason` field on the matching activity in the Compliance API. The feed at `GET /v1/compliance/activities` records an activity of type `org_hipaa_claude_code_cowork_restrictions_enabled` when the HIPAA configuration is applied to Claude Code (local mode) and Cowork (local mode) for the organization. Its `reason` takes one of three values:

- `"admin_opt_in"`: an administrator of your organization applied the configuration.
- `"enabled_by_anthropic"`: Anthropic applied it for the organization.
- `"unspecified"`: the remaining possible value, which your parser should also accept.

This activity covers the local modes of those two products.